**Spend limit reached with a Claude apps gateway**

**Spend limit reached** is the card that the Code tab of Claude Desktop shows when a Claude apps gateway blocks a user at a spend limit with a `429`. Its text depends on the session. Local Code sessions outside WSL show the gateway's message, in Claude Desktop 4.23118.0 or later. Other Code sessions show the card in Claude Desktop 19.9903.0 or later, with `Ask your admin for a higher limit.` where the gateway's message would be.